**Do server-side web tools bypass my environment's allowed hosts?**

*Since search and fetch don't execute in the container, I take it my `limited` network setting has no say over them. Correct?*

Half correct. In Claude Managed Agents (beta), `web_search` and `web_fetch` do run on Anthropic's servers, outside the sandbox. The conclusion is wrong, though: when a cloud environment uses `limited` networking, its allowed hosts limit both of those tools too.

So the allowed hosts matter for the web tools as well as for sandbox code such as `bash`. They are one limit among several. Each web tool also has its own domain list, your organization's web search and web fetch settings in the Claude Console apply, and `web_fetch` opens only URLs that have already appeared in the session.